**Q: Claude jumps in before I've finished my thought. How do I get it to stop cutting me off in voice conversations?**

You have three options in Claude's voice mode. The first is to shorten the pauses between your thoughts, because the default hands-free mode listens continuously and responds to natural pauses in your speech.

The second is push-to-talk mode, in which you hold a button as you speak and release it once you're done. That gives you more control over when Claude listens.

The third is to move somewhere quieter if you can, as background noise sometimes causes false interruptions. If Claude does cut in, simply start speaking again and it will stop and listen.